The content-strategy skill, one of the skills in Anthropic's Small Business plugin, pulls sales data from whichever authenticated connector the user chooses: QuickBooks, PayPal or Square. It covers the last 90 days, or the full history when less than 90 days is available. From that data Claude extracts four things: the product or service name, the date sold, the revenue and the quantity.